A team building an invoice-reconciliation agent adapted a launch script that hands each session's container its credential as a plain environment variable, `ANTHROPIC_WORK_SECRET`. They are now pointing that script at their self-hosted Claude Managed Agents server for production use.

The credential is the work item's secret, which the server accepts for one session only. For a production worker on a self-hosted server, the team delivers it through a file instead of that variable. The file must be readable only by the container's user, and `ANTHROPIC_WORK_SECRET_FILE` is set to the file's path.

One way to get the secret there has three steps. The launch script pipes the secret to the container's standard input. The container writes what it receives to the file. Only after the file exists does the container start the worker with `ant beta:worker run`.